**Design note: Claude Code behind an LLM gateway**

*Context.* Our gateway serves Claude models under custom identifiers, credentials come from Claude Code's `apiKeyHelper`, and responses sometimes pause mid-stream. We propose these values under the `env` key of `~/.claude/settings.json`:

```json
{
  "env": {
    "CLAUDE_CODE_ALWAYS_ENABLE_EFFORT": "1",
    "CLAUDE_CODE_API_KEY_HELPER_TTL_MS": "600000",
    "CLAUDE_BYTE_STREAM_IDLE_TIMEOUT_MS": "900000",
    "CLAUDE_ASYNC_AGENT_STALL_TIMEOUT_MS": "1200000"
  }
}
```

*Effort.* Claude Code may not recognize a custom model ID as effort-capable. `CLAUDE_CODE_ALWAYS_ENABLE_EFFORT=1` sends the effort parameter with every request regardless. Claude Opus 4.1, Claude Sonnet 4.5, Claude Haiku 4.5 and earlier models reject the parameter at the API, so Claude Code still excludes them to keep requests from failing.

*Credentials.* `CLAUDE_CODE_API_KEY_HELPER_TTL_MS` is the refresh interval, in milliseconds, for credentials when `apiKeyHelper` is in use. We chose 10 minutes.

*Stream pauses.* The byte-level streaming idle watchdog gets 15 minutes through `CLAUDE_BYTE_STREAM_IDLE_TIMEOUT_MS`, which is inside the range of 10 seconds to 30 minutes that Claude Code enforces by clamping. For that watchdog the variable wins over `CLAUDE_STREAM_IDLE_TIMEOUT_MS`. It does nothing to the event-level watchdog.

*Subagent stalls.* The stall timeout for subagents defaults to `600000` milliseconds (10 minutes), and the default grows if `CLAUDE_STREAM_IDLE_TIMEOUT_MS` is raised while the stream watchdog is on. We leave that variable alone and set `CLAUDE_ASYNC_AGENT_STALL_TIMEOUT_MS` explicitly to 20 minutes. On Claude Code v2.1.286 or later, the same timeout also covers workflow agents.